# How to configure a workload identity from the environment in the Anthropic Rust SDK

A workload identity (`credentials::WorkloadIdentity`) is a credential that the Anthropic Rust SDK's `build` method can pick up from environment variables. It is the second step of the SDK's credential search.

**1. Clear the variables that come earlier.** The search is used only if neither `ANTHROPIC_API_KEY` nor `ANTHROPIC_AUTH_TOKEN` is set, and a profile named by `ANTHROPIC_PROFILE` is chosen ahead of a workload identity.

```sh
unset ANTHROPIC_API_KEY ANTHROPIC_AUTH_TOKEN ANTHROPIC_PROFILE
```

**2. Set the required variables.** You need a federation rule ID, an organization ID and one identity token variable.

```sh
export ANTHROPIC_FEDERATION_RULE_ID="<rule id>"
export ANTHROPIC_ORGANIZATION_ID="<organization id>"
export ANTHROPIC_IDENTITY_TOKEN_FILE="<path to token file>"
```

`ANTHROPIC_IDENTITY_TOKEN` can take the place of `ANTHROPIC_IDENTITY_TOKEN_FILE`; either one satisfies the requirement.

**3. Add the optional variables if you have values for them.** The SDK sends these when they are set and does not require them.

```sh
export ANTHROPIC_SERVICE_ACCOUNT_ID="<service account id>"
export ANTHROPIC_WORKSPACE_ID="<workspace id>"
```

**4. Check the Rust code.** Do not set a credential on the builder, and do not supply an `authorization`, `api-key` or `x-api-key` header through `default_header` or `ANTHROPIC_CUSTOM_HEADERS`, because each of these skips the search.

**5. Test with a real request.** A successful `build` does not prove that the setup is complete. If a required variable is missing and there is no active profile (the third step of the search), `build` returns no error, and the requests that need a token fail instead.